Yuki's museum audio-guide app uses Claude through Google Cloud, in the Anthropic-managed setup. A visitor has closed their account, and the removal snippet Yuki saved earlier points at `api.anthropic.com` with an API key, which does not match how her project connects.

For Google Cloud (Anthropic managed), the Delete User Profile request goes to `claude.googleapis.com`, with the project in the path and the `global` location. The bearer token comes from `gcloud auth application-default print-access-token`. Once the app has stopped sending the profile's `uprof_` ID, Yuki runs:

```bash
curl https://claude.googleapis.com/v1/projects/$ANTHROPIC_GOOGLE_CLOUD_PROJECT/locations/global/claudeOrganization/invoke/v1/user_profiles/$USER_PROFILE_ID \
    -X DELETE \
    -H 'anthropic-version: 2026-10-21' \
    -H "Authorization: Bearer $(gcloud auth application-default print-access-token)"
```

The URL ends with the same `/v1/user_profiles/{user_profile_id}` path that the direct Claude API uses.